**Network hosts to allow for Claude Code on AWS GovCloud**

Four hosts should stay reachable from developers' terminals while a team updates Claude Code, if its Enterprise Admin Console connection is Amazon Bedrock in AWS GovCloud with no **Bedrock base URL** set. Developers still on a version earlier than 2.1.336 send traffic to `bedrock-runtime.<region>.amazonaws.com` and `bedrock.<region>.amazonaws.com`. Those on 2.1.336 or later need `bedrock-runtime-fips.<region>.amazonaws.com` and `bedrock-fips.<region>.amazonaws.com`. This second pair, which Claude Desktop also uses, is the set of FIPS endpoints.